**Giving up a right, and relying on a representation**

A known right, voluntarily given up with intent and knowledge, is the two-element baseline for waiver. A four-element baseline covers a different defense: there was conduct or a representation by the defendant, the plaintiff relied on it, the plaintiff's position changed detrimentally, and injustice would follow if estoppel were not applied. That is how equitable estoppel is worded, party labels included, in the element templates of the claim-chart skill in Anthropic's claude-for-legal repository, where the controlling pattern instruction or statute always prevails over the template.